**Keeping MCP tools stable during a conversation**

Remote Model Context Protocol (MCP) servers are free to change their tools at any moment, including while a conversation with Claude is in progress. An application on the Messages API's MCP connector can shield the conversation from that by having the API record each server's list and then holding that list fixed. Recording happens when the request sends either `mcp-client-2026-11-21` or `mcp-client-2026-09-15` as its beta header. This beta capability is called pinning an MCP server's tool list.